# Exercise set: interpreting three usage records

A tutoring app uses prompt caching on the Claude Messages API with the 5-minute TTL (cache lifetime). It moves one breakpoint, the block carrying `cache_control`, to the end of the conversation each turn.

| Turn | `cache_read_input_tokens` | `cache_creation_input_tokens` | `input_tokens` |
|---|---|---|---|
| 1 | 0 | 60,000 | 0 |
| 2 | 60,000 | 900 | 0 |
| 3 | 0 | 64,400 | 0 |

**1. What was the total input on turn 2?**

```text
total_input_tokens = cache_read_input_tokens + cache_creation_input_tokens + input_tokens
```

The total is 60,000 + 900 + 0 = 60,900 tokens. `input_tokens` alone would suggest zero, because it counts only uncached tokens after the last breakpoint. Cost and rate limit analysis needs all three fields.

**2. How is each column billed?** Creation tokens are cache writes, at 25 percent more than base input tokens for this TTL (a 1-hour write would cost 2x base). Read tokens cost a fraction of the base input price, with a multiplier specific to the model. `input_tokens` are charged as regular input.

**3. Turn 3 started one minute after turn 2, left earlier content and settings unchanged, and added 25 blocks. Why no reads?** The breakpoint landed 20 or more blocks past the last cache write, which put the prior entry outside the lookback window. This is one of three reasons to use multiple breakpoints.

**4. Name the other two reasons.** Sections that update at different frequencies can be cached independently, such as rarely changing system instructions and RAG context refreshed daily. The last reason is needing explicit control over what gets cached for cost optimization.